**`TypeError` from `output_format` in the Anthropic Python SDK. Do I have to rewrite every structured outputs call?**

Only the calls that pass a schema dictionary. In the Python SDK v1.0 and later, `output_format={...}` with a dictionary raises a `TypeError`. Switch those calls to `output_config`, which carries the schema for JSON outputs in `output_config.format`.

Calls that use a Pydantic model can stay as they are. Passing `output_format=Model` to `parse()` or `stream()` needs no edits and no beta header, because the SDK sends the model to the API as `output_config`. This is why the SDK argument keeps working even though the API's own `output_format` field is deprecated. Search your code for `output_format` and change the dictionary cases.